**Which Anthropic headers does the telemetry destination lookup accept?**

*Quick one: `anthropic-version` and `anthropic-beta` on Retrieve a Telemetry Destination. Required or not?*

Neither is required. On `GET /v1/organizations/telemetry_destinations/{destination_id}`, a beta organization endpoint of the Claude API, both headers are marked optional. `anthropic-version` takes a string, and the reference examples send `2026-10-21`. `anthropic-beta` takes an array of `AnthropicBeta` values.

Credentials are separate from those two headers. Here is a direct Claude API request that sends the version header and leaves `anthropic-beta` out:

```bash
curl https://api.anthropic.com/v1/organizations/telemetry_destinations/$DESTINATION_ID \
    -H 'anthropic-version: 2026-10-21' \
    -H "Authorization: Bearer $ANTHROPIC_API_KEY"
```